Infrastructure errors counted as failures, together with "no answer" treated as "negative", sit in the top severity level of an eval audit for a Claude API application. The first records a problem in the infrastructure as though the tested system had failed the case. The second merges the absence of an answer with a negative answer. Each can make the reported numbers actively misleading, so an audit report leads with them, ahead of issues that only add noise or limit generality.